# Code review: a quarterly report request for chat project usage

The script under review calls the Claude API's Get Chat Project Usage endpoint, available on a Claude Enterprise plan with a `read:analytics` key. It should report first-quarter 2026 activity for two users.

```bash
curl -G https://api.anthropic.com/v1/organizations/analytics/apps/chat/projects \
    -H "Authorization: Bearer $ANTHROPIC_API_KEY" \
    -d date=2026-01-01 \
    -d ending_date=2026-03-31 \
    --data-urlencode "filter[]=user_id:$USER_A" \
    --data-urlencode "filter[]=user_id:$USER_B" \
    -d order_by=message_count
```

**Wrong start parameter.** `ending_date` is valid only with `starting_date`. Replace `date` rather than adding to it, since the two are alternatives. `starting_date` is inclusive, in UTC, and 2026-01-01 is the earliest value allowed. It enables rollup mode, which returns one row per entity for the whole range.

**Off by one day.** The end of the range is exclusive, so `2026-03-31` drops the last day of March. Use `2026-04-01`. That stays within the limits, which are at most 366 days after the start and at most today. Omitting the parameter would default it to today, fixed when the first page is served.

**The filters are correct.** Two `filter[]` entries on the same dimension are ORed, so either user matches. A `project_id` or `rbac_group_id` entry added later would be ANDed with them. Those three dimensions are the only supported ones, others return 400, and the limit is 100 entries.

**The sort must go.** `order_by` supports only `project_id`, so `message_count` returns 400. Correcting the value is not enough: `order_by`, or `order` alone, returns 400 whenever the request filters on `user_id` or `rbac_group_id` or uses `group_by[]`.

```bash
curl -G https://api.anthropic.com/v1/organizations/analytics/apps/chat/projects \
    -H "Authorization: Bearer $ANTHROPIC_API_KEY" \
    -d starting_date=2026-01-01 \
    -d ending_date=2026-04-01 \
    --data-urlencode "filter[]=user_id:$USER_A" \
    --data-urlencode "filter[]=user_id:$USER_B"
```